**Q: Given a service account, how do I list, add and drop its workspaces? Anthropic SDK, Rust.**

Use `client.organization().service_accounts().workspaces()`, the Anthropic Rust SDK resource for the workspaces of one service account. It has three methods.

`list(WorkspaceListParams)` sends `GET /v1/organizations/service_accounts/{service_account_id}/workspaces`, and awaiting it returns `Page<ServiceAccountWorkspaceMember>`. `add(WorkspaceAddParams)` sends `POST` to the same path and returns one `ServiceAccountWorkspaceMember`. For dropping a workspace, `remove(WorkspaceRemoveParams)` sends `DELETE /v1/organizations/service_accounts/{service_account_id}/workspaces/{workspace_id}` and returns `WorkspaceRemoveResponse`.

Watch the types when you write your handlers: the items that `list` and `add` return are `ServiceAccountWorkspaceMember` values, not `Workspace` values.